For a sales-coaching dashboard, Connor wants to show who is speaking, who came and went, and who shared a screen or turned on a camera during a Zoom call. He needs to decode the numbers arriving on the control connection.

The manual RTMS WebSocket example in the Zoom plugin for Claude (`anthropics/knowledge-work-plugins`) maps them. On the signaling WebSocket, `msg_type` 6 is EVENT_UPDATE, 8 is STREAM_STATE_UPDATE and 9 is SESSION_STATE_UPDATE. Inside an EVENT_UPDATE the example reads a separate event type:

```javascript
const eventType = msg.event?.event_type ?? msg.event_type;
```

Event type 2 is ACTIVE_SPEAKER_CHANGE, 3 is PARTICIPANT_JOIN, 4 is PARTICIPANT_LEAVE, 5 is SHARING_START, 6 is SHARING_STOP, 8 is PARTICIPANT_VIDEO_ON and 9 is PARTICIPANT_VIDEO_OFF. Connor keeps the two numberings apart, since 6, 8 and 9 mean one thing as `msg_type` and another as `event_type`.